`seedance-2.0-i2v` (Seedance 2.0 Image-to-Video) matches `seedance-2.0-r2v` (reference-to-video) on output settings, according to the QuickDesign skill's model card. It uses the same duration grid of 4–15 seconds, the same resolutions and the same aspect ratios. On sound, the card says i2v does support native audio but has no voice continuity primitive, the building block for keeping a voice continuous across the segments of a video.